A product manager who hopes to pass a Claude safeguards feature along to paying customers needs Anthropic to approve the company for that. Until it does, only the organization's internal use is allowed. The feature is still a beta and is made available under whatever agreement the company has with Anthropic, which might be the Service Specific Terms, the Commercial Terms of Service or the Internal use only terms. Its name is Enterprise Frontier Safeguards, or EFS.